A QA engineer has been scraping terminal output to archive her plugin's test scores, and the parsing script is fragile. `claude plugin eval` in Claude Code (v2.1.269 or later) offers a machine-readable result. `--json [path]` prints the result document to stdout, or writes it to a path ending in `.json`:

```bash
claude plugin eval . --json results.json
```

The target goes first, since `--json` takes an optional path and would read a following target as its value.

The option also makes the run quiet, with no progress lines and no summary table. That suits a CI job but shows little while debugging. When a case scores low and she wants to know why, she runs it locally without `--json`, so the per-run progress and the lines from each grader, the pass/fail checks, are printed.